`stop_reason: "schema_enforcement_failed"` is what the Claude API returns on Claude Opus 5.6 and Claude Sonnet 5.6 when structured output never matches the requested JSON schema. The response arrives with HTTP status 200 and is billed. In a batch, the result is reported as `succeeded`. Anthropic's SDKs neither retry the request nor raise an API error for it. Amazon Bedrock differs, reporting the failure as a 400 or as an `error` event on a stream.